**I'm building an agent that fixes failing tests, and honestly I can't predict which commands it'll need. Do I really have to enumerate them all up front for `claude -p` or the Agent SDK?**

No. Start the run in auto mode, the Claude Code permission mode in which a classifier model reviews calls, and you list nothing beforehand.

CLI:

```bash
claude -p "Run the test suite and fix any failures" --permission-mode auto
```

TypeScript Agent SDK:

```typescript
const options = {
  permissionMode: "auto"
};
```

Python Agent SDK:

```python
from claude_agent_sdk import ClaudeAgentOptions

options = ClaudeAgentOptions(permission_mode="auto")
```

The option is `permissionMode` in TypeScript and `permission_mode` in Python. Auto mode needs a supported model, and an organization can turn it off. When it's unavailable, Claude Code starts the session in Manual mode instead.